**Listing a session's files from the `ant` CLI**

*I like poking at my Claude Managed Agents sessions from the terminal with `ant`. I found `ant beta:files list --scope-id`. The command already says "beta", so is that all I need to type?*

One more flag is required. Add `--beta managed-agents-2026-04-01` to the command, where `SESSION_ID` holds your session's ID:

```bash
ant beta:files list --scope-id "$SESSION_ID" --beta managed-agents-2026-04-01
```

The `--scope-id` option narrows the listing to one session's files, and that filter requires the beta header for Managed Agents, which is in beta. The word `beta` in `beta:files` doesn't remove the need for the flag. The Anthropic SDK has the same requirement, met by passing `betas: ["managed-agents-2026-04-01"]` on `client.beta.files.list`.